Green fees and tee times at a golf club are rearranged by an agent, and the pro shop manager wants the final say when it stops to ask. After closing time, no one is at the counter.

Claude Managed Agents marks a paused call with `evaluated_permission` equal to `:ask`. The client replies from inside the stream loop with a `user.tool_confirmation` event, whose `tool_use_id` is the paused event's id and whose `result` is `"allow"` or `"deny"`. In the Anthropic Ruby SDK:

```ruby
if event.evaluated_permission == :ask
  client.beta.sessions.events.send_(
    session.id,
    events: [{
      type: "user.tool_confirmation",
      tool_use_id: event.id,
      result: approve(event) ? "allow" : "deny"
    }]
  )
end
```

`approve` is not an SDK method. The developer writes it, either to ask a person or to apply a rule. For the club, it prompts the manager during the day and returns false for unattended evening runs. It must never allow every paused call.